A ticket asking for a refund can be labeled in two stages when routing with Claude. The first stage chooses Billing Questions over the other broad options, Technical Issues and General Inquiries. The second stage looks only at billing intents and picks Refund Requests over Invoice Clarification and Payment Processing. In this example of hierarchical classification, the first stage is the top-level classifier and the second is the sub-classifier, of which each broad category has its own.